**Odd one: I added a small logging subclass to my browser driver, and now Claude is offered actions my driver never implemented. What changed?**

Your subclass presumably overrides `execute`, and that alters what the SDK advertises. In the beta browser toolset of the Anthropic Python and TypeScript SDKs, a member (an individual tool) that your driver doesn't implement is normally sent to the API as disabled. Once `execute` is overridden, the SDK regards all members as implemented. Claude then gets every member that's on by default, including ones your driver can't serve.

Disable the unserved members through `configs` before you use the driver. Each needs an entry of the form `{"enabled": False}` in Python or `{ enabled: false }` in TypeScript, keyed by the member's name.